A cause that affects a whole run and a cause that affects one part lead to different root causes. For that reason `root-cause-capa`, the skill in the claude-for-manufacturing plugin that consumes nonconformance reports, needs more than a suspect quantity. It needs the judgment behind the quantity, made explicit and with its assumption stated, on whether the cause was a one-off or run-wide. The plugin's NCR contract requires this explanation of why the scope is not narrower in a field named `scope_reasoning`.